**Where inboxes are deleted in Zoom Contact Center**

Deleting inboxes through the Zoom Contact Center API goes to the collection path, not to the path of one inbox. The request is `DELETE /contact_center/inboxes`, operation `inboxesDelete`. According to the Zoom plugin's endpoint inventory, `/contact_center/inboxes/{inboxId}` has only two listed methods: GET for fetching an inbox (`getInbox`) and PATCH for updating it (`inboxUpdate`). Creating an inbox and listing inboxes also use the collection path, as POST (`inboxCreate`) and GET (`listInbox`).

```
DELETE https://api.zoom.us/v2/contact_center/inboxes
```